Deleting a chat, session, or task in Claude also affects any usage summary that drew on it. The app hides that summary, and your data export normally excludes it. These summaries are monthly recaps, shown under Reflect in Settings on Free, Pro, Max, and Ultra plans. You might still see one in an export after deleting the underlying conversation, because such a recap is sometimes kept in storage longer. It can keep turning up in exports until removal actually takes place.